Customers of a 3D-printing shop send in part files and get a price from a Claude-based estimator. The shop's developer turned on trace export from the Claude API, yet three things never show up: the file uploads, her own material-cost function, and the geometry check that runs in a sandbox she hosts.

All three are outside what OpenTelemetry API tracing records. Client tools executed by the tool runner, tools in a self-hosted sandbox, and other requests from the SDK, such as uploading files, are captured by SDK tracing, the kind emitted by the Anthropic SDK. To add it, she installs the SDK and registers a tracer provider in code, which takes no special permission. She can leave API tracing on, since running both puts a request's SDK and API spans (its individual steps) in one trace.